Running Claude Code cloud sessions on your own Linux or macOS machines takes a process that executes those sessions, and that process is the self-hosted runner. If you also want new runners to start when sessions wait in the queue, you add a second, optional process: the autoscaling orchestrator. Defaults such as `/workspace` and `~/.claude` assume Linux or macOS, and a Windows machine is unsupported as a runner host. To check which flags your installed version accepts, treat the output of `claude self-hosted-runner --help` as authoritative. These processes belong to self-hosted environments, which Team and Enterprise plans can use in public beta.